**Q: We're moving off Standard and Premium seats to the single Claude Enterprise seat. Our spend limits only apply to usage credits, so I can leave them alone, right?**

Don't leave them unchecked, because what they measure changes. Usage credits let members of a seat-based Enterprise plan keep working past their seat's usage limits. Once you're on the single Enterprise seat, spend limits count all usage, not only usage credits. A low figure can therefore block your users quickly after the switch.

Before the move, open **Organization settings > Usage** and go through the spend limits at all three levels: organization, group, and individual.